Over a school year, a high school teacher has invited colleagues to many Claude chats about lesson plans and rubrics. She started a handwritten list of who could see what, lost track of it in March, and now dreads opening every old conversation to check.

Claude keeps that list for her. In Settings > Privacy, the Shared chats area shows each chat she has shared, together with the date and the people who have access. She can review her sharing from this one place instead of visiting each chat's share dialog.

The same list lets her act on what she finds. Sharing can be turned off per chat, so she can close last autumn's material while leaving this term's chats shared with the colleagues who still use them.